The singleton hierarchy of the Zoom Windows Meeting SDK is a tree of objects reached by navigating from root services. The Zoom plugin's guide in Anthropic's knowledge-work-plugins repository assigns each depth a design purpose. Level 1 services handle lifecycle management: they are created once and destroyed at cleanup. Level 2 controllers group features, with one controller per domain. Level 3 helpers provide role-based access, with different helpers for host and attendee. Level 4 batch helpers optimize performance by replacing N individual calls with bulk operations.